Timers wrapped by hand around every model call are how a ticket-resale marketplace measures Claude today. Its listing checker sends Messages API requests through Amazon Bedrock, and an older pricing helper uses Amazon Bedrock (bedrock-runtime). The developer wants those measurements in the same dashboard as the rest of the backend.

OpenTelemetry tracing can replace the timers in both services. It is available for the Messages API on all models, on Amazon Bedrock and on Amazon Bedrock (bedrock-runtime). OpenTelemetry is a vendor-neutral standard that most observability platforms support: a trace records one request through the system, and each span is a step within it. One limit matters for future plans. The Messages API is the only API listed with OpenTelemetry support on these two platforms, and Managed Agents tracing isn't listed for either.